"Would tickets get assigned sooner if we read the answer while it's still arriving?" a reviewer asks on a pull request at a moving company. The code under review sends customer emails to Claude and hands each one to a dispatch or claims team.

Receiving a reply incrementally is called streaming, and Anthropic's ticket classification example for the Claude API leaves it off. The prompt asks for a summary in `<summary>` tags followed by a label in `<intent>` tags, and the code parses both from the whole response at once with regular expressions. The Python SDK deployment code makes the choice visible by passing `stream=False` in its call to `claude-haiku-5-5`.

```python
message = client.messages.create(
    model="claude-haiku-5-5",
    max_tokens=2048,
    output_config={"effort": "low"},
    messages=[{"role": "user", "content": classification_prompt}],
    stream=False,
)
```